**Why do our Enterprise cost numbers show only usage credits?**

*I pulled cost data from the Claude Enterprise Analytics API expecting our full spend. We pay by seat. Did I query it wrong?*

What you see matches how the API treats your plan. The cost and usage endpoints, which report per-user and organization-level token usage and cost over time, apply to usage-based Enterprise plans. On a seat-based Enterprise plan they reflect usage credits only.

The limit is specific to cost and usage. Engagement and adoption data from the Claude Enterprise Analytics API, such as user activity, active-user summaries, and project, skill and connector usage, is available on all Enterprise plans, seat-based ones included. Note too that these cost and usage report endpoints are legacy, though still supported, and new integrations should use the Usage and Cost Analytics API.